After a product rename, a developer advocate named Luis has to reorganize the guides in his team's Redocly project. Several pages must move to a new folder, some need new names, one page is new, and the links, images and titles have to be brought in line.

In the Redocly plugin for Claude, this work falls to the `redocly-authoring` skill, which is used when writing or changing content in a Redocly project. It covers adding, moving or renaming pages, which is the core of Luis's list. It also covers choosing file names and URLs, links and images, page titles and front matter, and Markdoc tags. Because his task concerns content pages, `redocly-authoring` is the fit; adding or changing API reference docs is handled by another skill in the plugin, `redocly-api-docs`.